**Questions from a new owner of an older Linked billing app**

An engineer who inherits an OAuth app for Linked billing may find an unfamiliar scope on it. Linked billing, in beta on the Claude API, lets customers cover their Claude usage in a product through their own Claude organization.

*Why does my app list `org:billing_attribution`?*

It is a deprecated scope. Apps that were created before `billing:attribution` existed can still have it.

*Can I remove it now and restore it if I change my mind?*

No. Taking `org:billing_attribution` off the app on the **Permissions** tab of the Claude Console is permanent, and the scope can't be added again afterward.

*How are customers who approved only this scope billed?*

Your back end bills them as the operator service account, the identity it authenticates as. No other route exists, because this approval gives the customer no token of their own. The `access_token` that their code exchange returns doesn't change that, and it shouldn't be used as a customer's token.

*What would make billing stop for them?*

Either of two events does it. One is the end of that customer's connection. The other is turning off operator-only authentication for the app, a change that leaves only customers' own access tokens able to bill.

*If I want them on the current scope, do I unlink them first?*

Leave them linked. Send each one through the approval they completed originally, keep their existing user profile, and ask for `billing:attribution offline_access`. The app needs `billing:attribution` and **Offline access** turned on, plus a default workspace, before you do this.